**Why a new session may open on Opus 5.5**

A new terminal or VS Code session in Claude Code 2.1.354 remains on Opus 5.5 under two conditions together: fast mode is on, and Opus 5.6 can't run fast in that environment. The user moves to Opus 5.6 by choosing it in the model menu. Among the places where Opus 5.6 gained fast mode in that version are Claude Models on Google Cloud (Anthropic managed) and Google Cloud's Agent Platform, also labelled Vertex.